A contractor joins a theater-ticketing nonprofit to give its seat-exchange agent secretless access to an MCP server. The agents run in a separate workspace rather than the Default Workspace, and the administrator asks which role and login to hand over.

The work involves workload authorization grants (WAG), a beta feature of Claude Managed Agents available by request. Setting up a `wag` credential takes permission to create vaults and credentials in the workspace where the agents run. In the Default Workspace, the `developer` organization role has that permission. In any other workspace, including this one, the Workspace Developer role has it.

For authentication, the contractor can use CLI sign-in, Workload Identity Federation, or a Developer API key. The administrator should not offer an Admin API key, because Admin API keys aren't supported for this setup.